# Review Notes on a Draft Plan for the Claude Tag Salesforce Connector

A colleague drafted a rollout plan for connecting Salesforce to Claude Tag. Four lines need correction.

> "Each rep signs in so that Claude can act with the rep's Salesforce account."

The connector doesn't work that way. Claude connects with its own credential, not a person's, and the connector uses the OAuth 2.0 client credentials flow. Remove the per-rep sign-in step.

> "The Salesforce credential gets added inside the sandbox."

Injection happens outside the sandbox. The Agent Proxy injects the credential at the network boundary.

> "Save the connector first. It stays off until we choose channels."

For the first credential added for a service from the **Claude's connectors** tab, the opposite holds: it is on in every workspace and channel as soon as it is saved. Since the plan calls for narrower reach, move the step that settles where the connector applies ahead of the save.

> "If the host turns out to be wrong, we rebuild the connector."

The host can be edited on the existing connector. Go to **Organization settings > Claude Tag > Claude's connectors**, click **Salesforce**, and find the credential's row in the **Access from** table. Open that row's menu and click **Edit**. The **Edit connection** dialog labels the setting **Allowed hosts**, whereas the original connect form calls it **Allowed websites**. Enter the correct host, such as `yourcompany.my.salesforce.com`, and click **Save**.